Before choosing a model for a home-energy advisor, a developer lists one requirement. The agent reads meter data and tariff tables in several steps, and whatever it reasons between those steps must be in a predictable kind of block so that the chat view can fold it away.

In the Claude API, reasoning between tool calls always appears in thinking blocks on these models:

- Claude Fable 5.2, Claude Fable 5.1, and Claude Fable 5
- Claude Mythos 5.2, Claude Mythos 5.1, Claude Mythos 5, and Claude Mythos Preview
- Claude Opus 5.6, Claude Opus 5.5, Claude Opus 5, Claude Opus 4.8, and Claude Opus 4.7
- Claude Sonnet 5.6 and Claude Sonnet 5.5

With any of them, the view can fold by block type. The guarantee is about location, so the code still has to handle requests where Claude doesn't think at all.